**We save chats as ORM rows (role, text, attachments) and rebuild the `messages` array on each turn. Seems standard. Any risk with newer Claude models?**

There is on models with preserved thinking, such as Claude Fable 5.2, Claude Mythos 5.1 and Claude Haiku 5.5. The Claude API requires the history before a `thinking` block to match what originally produced it. Rebuilding messages from database or ORM objects can be lossy, and differences such as interior whitespace, `tool_use.input` values or tool-result text all count. Check whether your replay uses those objects or the stored wire JSON, meaning the messages as they actually went over the API.

Then check lifecycle events. A restart, resume, deploy or new template version that re-renders the system prompt or the opening message also breaks preserved thinking.